**My prototype is finished. How do I get Anthropic to stop holding the test files?**

*I uploaded a pile of sample CSVs through the Claude Files API during a hackathon. If I just stop referencing them, do they go away?*

Not referencing a file doesn't remove it. The Files API is not eligible for zero data retention, and it keeps each file until one of two things ends its retention: you delete the file explicitly, or the file reaches its configured expiration.

For leftover samples, the direct route is to list your files with `GET /v1/files`, pick out the `file_id` values you no longer want, and delete them. Listing and deleting are both free operations, and file-related calls are limited to approximately 500 requests per minute.